Lucia schedules campaigns that run in many locations. One ad was cleared last week and now needs to run somewhere new, where a different rule might apply. She asks whether that means paying for another review, and what happens when the system can't tell.

The rule engine in Anthropic's "Content policy enforcement with Claude" cookbook lets rules be scoped to placement, meaning where content appears. Its example is "only in New Jersey".

Re-checking content under a different placement or a new ruleset version costs nothing. The engine makes no model calls; it applies rules to fields that Claude has already extracted from the submission.

Uncertainty has its own path. When the model couldn't determine something that a rule needs, the submission goes to human review instead of getting a guess.